To be generous, a developer at a sports league's office wants to give her prompt-screening server the longest wait available, though it reliably answers far sooner.

The better choice in Claude Enterprise's Inference hooks is the lowest value that the AI security server can reliably meet. **Prompt verdict timeout (ms)** accepts 1 to 10,000ms and defaults to 5,000ms. The budget covers the entire exchange, and a verdict that arrives late counts as an unreachable server, so the failure handling **Mode** decides what happens to the request. The field sits under the **Check prompts and tool calls** switch, or under **Failure handling** when the page doesn't show that switch, and **Save changes** stores it. It remains editable with the switch off, because **Test connection** and the circuit breaker's recovery checks use the same timeout.